The quote-build skill of Claude for Manufacturing forbids Claude from substituting a plausible figure when a rate is not on file at all. That case means no `MFG_*` variable is set, nothing is confirmed in the plant profile, and the profile holds no placeholder either. Claude builds the cost buildup as far as the point where the rate is needed, then states exactly which rate is missing and which lines it blocks. The skill warns that an invented burden rate makes a quote wrong in a way nobody will catch until the job runs.